# Worked example: which difference between two sessions splits the cache?

Two engineers, Priya and Tomas, run the same TypeScript agent built on the Claude Agent SDK. Both use the `claude_code` preset, which is the Claude Code CLI's system prompt, and both add an identical `append` string. Their sessions do not share a prompt cache entry for the system prompt. Here is how their setups compare.

| What differs | Where Claude Code delivers it | Splits the system prompt cache? |
| :- | :- | :- |
| CLAUDE.md content | Conversation | No |
| Working directory | Conversation | No |
| Platform, shell, OS version | Conversation | No |
| Auto memory location | System prompt, before `append` | Yes, by default |

Only the last row matters. Because the preset embeds the auto memory location ahead of the `append` text, matching presets and matching `append` strings are not enough when that location differs. Aligning their shells or CLAUDE.md files would change nothing.

The pair fix it with one extra field on the preset object, available in `@anthropic-ai/claude-agent-sdk` v0.2.98 or later:

```typescript
query({
  prompt: "Triage the open issues in this repo",
  options: {
    systemPrompt: {
      type: "preset",
      preset: "claude_code",
      append: "You operate Acme's internal triage workflow. Label issues by component and severity.",
      excludeDynamicSections: true
    }
  }
})
```

Their system prompts now match, and any further agent started with this configuration can reuse the same cached prompt. The per-user text still reaches Claude through the first user message, where it carries marginally less weight, so auto memory guidance may be followed less consistently.